**Polyglot shop: what's the credentials option called in each SDK?**

*We have services in several languages calling Claude Models on Google Cloud (Anthropic managed), and each already holds a Google credentials object. Can all of them hand it to the client?*

All except Go, whose SDK doesn't have this option. Elsewhere, pass the object when you create the client:

| SDK | Option |
| --- | --- |
| Python | `credentials` |
| TypeScript | `googleAuth` |
| C# | `GoogleCloudClientOptions.GoogleCredential` |
| Java | `.googleCredentials()` |
| PHP | `googleCredentials` |
| Ruby | `google_credentials` |
| Rust | `.auth(credentials)` |

The object takes priority over Application Default Credentials, while a token provider takes priority over the object. Go services can pass an `oauth2.TokenSource` as `TokenSource` or rely on Application Default Credentials.